When screen reader support is wanted for just one Claude Code session, with no environment variable or settings file to change, the mode can be requested at launch. That session then outputs linear text for tools like NVDA or VoiceOver instead of boxes and animations. The way to do it is to add the `--ax-screen-reader` flag to the `claude` command:

```bash
claude --ax-screen-reader
```